Adaptive thinking, requested in the Claude API Python SDK with `thinking={"type": "adaptive"}`, is the recommended form of extended thinking on Fable / Mythos 5/5.1/5.2, Opus 4.6+ and Sonnet 4.6+. It takes the place of a fixed thinking budget, the token count that older models accept through `budget_tokens`.

```python
response = client.messages.create(
    model="claude-opus-5-6",
    max_tokens=16000,
    thinking={"type": "adaptive"},
    messages=[{"role": "user", "content": "What is 27 * 453?"}]
)
```